Payments, banking, and medical accounts belong in a person's own browser, handled by that person rather than by Claude. Cookie imports should be limited to sites a task really requires. After a login to a site that Claude should not revisit, browsing data should be cleared. Together these steps help protect sensitive information for anyone who hands web work to Claude through the built-in browser that comes with Claude Desktop.